**Q: I assumed MCP servers had to keep finished tasks forever, but one told me "Task not found" for an old task. Is that a server bug?**

Not necessarily. SEP-2663, the MCP Tasks Extension proposal created 2026-04-27, does not require servers to retain tasks indefinitely. A server that has purged an expired task is compliant when it answers that the task cannot be found.

The code alone won't separate the cases: SEP-2663's examples use `-32602` for "Failed to retrieve task: Task not found" and also for an expired task:

```json
{
  "jsonrpc": "2.0",
  "id": 71,
  "error": {
    "code": -32602,
    "message": "Failed to retrieve task: Task has expired"
  }
}
```

The SEP is Final and records the accepted design, and the current MCP specification covers later changes.